League CEO Dan Galperin told Anthropic that security is the first question on everything the healthcare software company does. He said Anthropic's controls let League tier model access, manage which connectors are available and to whom, and set the boundaries it needs. Galperin called Claude Security excellent and described the spend and usage transparency as the best League has seen in this market. Most important to him, Anthropic already understands what it takes to operate in a regulated industry.